**Self-check quiz: control flow of the Anthropic Go SDK's manual tool loop**

**1. Which import and which method does Anthropic's sample loop use to call Claude?**
It imports `github.com/anthropics/anthropic-sdk-go/v2` and uses the non-beta method `client.Messages.New(context.Background(), anthropic.MessageNewParams{...})`, with `Model: "claude-opus-5-6"` and `MaxTokens: 16000`.

**2. True or false: after the first request, only new messages need to be sent, and `Tools` can be dropped.**
False for this loop. Each request passes the full accumulated `Messages` slice and the same `Tools`.

**3. Put these steps of one iteration in order:** (a) run the tool calls, (b) print text blocks, (c) call the API, (d) break unless the stop reason is `tool_use`, (e) append the results as a user message, (f) append the reply to the history, (g) continue on `pause_turn`.
The order is c, f, b, g, d, a, e.

**4. Which single call performs the conversion in step (f)?**
`resp.ToParam()` does, turning the response `Message` into a `MessageParam`: `messages = append(messages, resp.ToParam())`. It runs before any of that reply's tool calls are handled.

**5. The stop reason `pause_turn` signals that a server-side tool reached its iteration limit. Given this guard, what is `pauses` after the sequence pause, pause, `tool_use`, pause?**

```go
if resp.StopReason == anthropic.StopReasonPauseTurn {
    pauses++
    if pauses > 5 {
        log.Fatal("turn still paused after 5 resumes")
    }
    continue
}
pauses = 0
```

It is 1. The counter reaches 2, the unpaused `tool_use` response resets it to 0, and the last pause raises it again.

**6. When does that guard stop the program?**
It stops on the sixth paused response in an unbroken run, when `pauses > 5` first holds. Pauses separated by an unpaused response do not add up.